# Worked Example: Running a Token Server for the Zoom Cobrowse SDK

A developer adding the Zoom Cobrowse SDK to a site needs JSON Web Tokens (JWTs) for customers and agents. A cobrowse JWT is signed with the SDK Secret, not the API Secret, using `HMACSHA256(base64UrlEncode(header) + '.' + base64UrlEncode(payload), ZOOM_SDK_SECRET)`. That signing must take place server-side to protect the SDK Secret, so the developer runs a token server. The cobrowse guide in the Zoom plugin for Claude points to Zoom's official auth endpoint sample for this job.

The developer clones the sample, installs its dependencies, writes a `.env` file and starts it:

```bash
git clone https://github.com/zoom/cobrowsesdk-auth-endpoint-sample.git
cd cobrowsesdk-auth-endpoint-sample

npm install

cat > .env << EOF
ZOOM_SDK_KEY=your_sdk_key_here
ZOOM_SDK_SECRET=your_sdk_secret_here
PORT=4000
EOF

npm start
```

The `.env` file holds three values: the SDK Key, the SDK Secret and the port, which the guide sets to 4000. The server runs on the base URL configured for the token service.

To get a customer token, the developer sends a POST to that base URL:

```javascript
// POST https://YOUR_TOKEN_SERVICE_BASE_URL
{
  "role": 1,           // 1 = customer, 2 = agent
  "userId": "user123",
  "userName": "John Doe"
}

// Response
{
  "token": "eyJhbGciOiJIUzI1NiIs..."
}
```

The `token` field in the response is the JWT. Changing `role` to 2 in the request asks for an agent token instead.

Each token carries an `exp` field, its expiration timestamp in epoch time. The Cobrowse SDK allows a minimum of 30 minutes and a maximum of 48 hours for this expiration.